If intelligence becomes more available to every customer each year, Atlassian itself included, and its cost falls at the same time, what is the most sustainable differentiation a company can have? "It's just the context" was the answer given in Anthropic's Atlassian case study, with this explanation: "It sounds like an abstract term, but the context is really just the knowledge they have everywhere." Both the question and the answer came from Sherif Mansour, Head of AI at Atlassian.